"Why does our pass rate look so good?" asks a developer whose real-estate listing writer runs on the Claude API. His scoring script starts every test case as passed and flips it only when the grader, the code that judges an answer, reports a problem. When the grader crashes, nothing flips.

An eval runner has to keep infrastructure failures apart from model failures, in both directions. Silently scoring a failure as a pass contaminates the headline number just as scoring it 0 does. He should check how the runner treats six situations:

- a timeout
- an API or rate-limit error that persists after retries
- output that cannot be parsed
- a response cut off at `max_tokens`
- a tool that threw
- a grader that itself failed

None of them may be silently scored and mixed in with Claude's real answers.